**Immutable fields on an `mcp_oauth` credential**

`mcp_server_url`, `token_endpoint` and `client_id` are immutable on an `mcp_oauth` vault credential in Claude Managed Agents. Once the credential exists, none of the three can be changed. For that reason, Anthropic's Sentry triage quickstart handles re-authorization by replacing the credential rather than updating it: the old one is archived and `./agents/setup.sh` creates a new one after browser approval.